An LLM gateway or provider may lack support for interleaved thinking. When Claude Code is routed through such a service, you can stop it from sending the interleaved-thinking beta header. The control is the environment variable `DISABLE_INTERLEAVED_THINKING`, and the value to use is `1`. Adding it under the `env` key of `~/.claude/settings.json` makes it apply however `claude` is launched:

```json
{
  "env": {
    "DISABLE_INTERLEAVED_THINKING": "1"
  }
}
```